**Decision guide: keeping Claude Design output on brand**

Claude Design, Anthropic's product for building visuals, matches a company's look by working from a design system, meaning the company's components or its fonts, colors, and guidelines. Four questions cover the main setup choices.

**Where does the material live now?** Claude Design accepts design systems from a GitHub repo, design files, a local codebase, or raw uploads, and it can hold one system or several. Claude builds with those real components, compares its output with the design system, and corrects it before the user sees anything.

**Which tool should create the system?** An organization that already has a React design system is best served by creating it with Claude Code. A brand design system consisting of fonts, colors, and brand guidelines works best when created in any conversation with Claude.

**Does the work start in Claude Code?** Two slash commands apply. To pull a design system in from Claude Code, use:

```
/design-sync
```

To create, edit, and sync design projects from a Claude Code session on desktop or in the terminal, use:

```
/design
```

Asking Claude in that session to turn an idea into a design also works.

**Should everyone use the same system?** Larger teams can rely on an admin role, which can approve one standard system and lock down edits so the work can match company guidelines. An admin who locks a team to a single approved design system helps keep designs on brand regardless of the user.